128 KiB (32 pages of 4 KiB) is the Linux limit on a single `sh -c` argument, and a large sandbox profile can exceed it. When the profile cannot fit while leaving 4 KiB for a caller's own prefix, only the mount paths move out, into an unnamed file opened with `O_TMPFILE`; the command and environment do not move. The wrapping process keeps the file open, and bubblewrap receives it on fd 9 as `--args 9`. Anthropic Sandbox Runtime (srt) uses this route for over-long profiles.